**How much new work is adding subagent panes to my chat UI?**

*My app already renders live text from a Claude Managed Agents session stream. Product wants a pane per subagent, and I've budgeted a week for a new parser. Reasonable?*

A new parser isn't needed. In the Managed Agents beta, a session thread's stream handles previews the way the session-level stream does. It takes the `event_deltas[]` query parameter with the same two values, `agent.message` and `agent.thinking`. Its `event_start` and `event_delta` events have an identical shape. Your accumulate-and-reconcile logic, which collects fragments and swaps in the buffered `agent.message` when it arrives, applies as written.

What you add is one connection per subagent thread, each opted in separately, and one accumulator instance for each stream connection. The primary thread plus three subagent panes means four connections and four accumulators.